**Cutting off a departing employee from decks and docs**

When someone leaves, an admin on a Claude Team or Enterprise plan wants them to stop reaching the organization's artifacts, such as decks, designs, and docs. That access ends together with their membership. The action that does it is removing the person from the organization, and a removal that comes through the identity provider counts.